A security consultant adds `ultrathink` to one hard prompt in Claude Code to raise the effort for that turn. A safety classifier flags the prompt, and the session moves to a fallback model. She assumes the raised effort will now stick for the rest of the afternoon.

It won't. Automatic model fallback normally keeps the effort level that the flagged request ran at, but effort set for a single turn is treated differently. If `ultrathink` raised the flagged turn, or a skill's `effort` frontmatter set its level, that level applies to that turn. Later turns run at the level that Claude Code's effort resolution order gives the fallback model.

To see what her session is set to after the switch, she runs `/effort status`. If she wants a higher level for the following turns, she chooses it with `/effort`.